**Q: Device and network events, Zoom Video SDK for Web: which names does the Zoom plugin's quick reference list?**

The quick reference table in the partner-built Zoom plugin for Claude gives two entries for each. Device lists `device-change`, fired when devices are added or removed, and `device-permission-change`, fired when device permissions change. Network lists `network-quality-change` and the `*-statistic-data-change` events. That starred entry is a pattern and not a name you register. The full events reference describes two events that match it, `video-statistic-data-change` and `audio-statistic-data-change`, which fire when video or audio statistics change.